**Q: I'm reviewing integrations before we turn them on. Am I right that the Givebutter app for Claude exposes five tools? What are they called?**

A: You're right, there are five. The Givebutter app in the Claude marketplace, which connects a nonprofit's Givebutter fundraising account to Claude, lists these tools:

- `givebutter_help_center`
- `givebutter_load_entity_context`
- `givebutter_query`
- `givebutter_who_am_i`
- `givebutter_widget_helper`

All five names start with the `givebutter_` prefix. The marketplace listing gives the tool names without individual descriptions. It does say that Givebutter builds and maintains the app, and that through it Claude can only access what the connected Givebutter account can see.